The GitHub App page on a GitHub Enterprise Server (GHES) instance is where the newly created Claude Code app gets installed. From that page, the admin installs it on the repositories or organizations that Claude should access. Starting with a subset is fine, since more can be added later. GHES support is available for Team and Enterprise plans.